# Decision Guide: Getting a Predictable Result from the Thinking Prefix Check

Claude models with preserved thinking, such as Claude Opus 5.6 and Claude Opus 5.5, run a prefix check: they verify that `system`, `tools`, and earlier messages are unchanged for each thinking block you send back. These questions lead to a handling strategy.

**Can your integration be append-only?** Return each assistant turn exactly as received, build `system` and `tools` once per conversation, and put updates in new messages at the end. Code written this way doesn't cause prefix check failures.

**Do you want every failure to be catchable?** Send `prefix_mismatch_behavior` as `"error"` on every request, and each failure becomes a 400 error. The setting, added by the beta header `thinking-binding-controls-2026-08-01`, selects the outcome so that it no longer depends on the model. Java and PHP spell it `prefixMismatchBehavior`. C# and Go spell it `PrefixMismatchBehavior`.

**Are you doing neither?** Then your code needs two paths. One catches the 400 error. The other watches for failing thinking that reached Claude without any error.

**Do you call Claude Fable 5.1, Claude Opus 5.5, Claude Sonnet 5.5, or Claude Haiku 5.5 on a cloud platform?** On two platforms, a date matters when the setting is unset. On Amazon Bedrock, the 400 error applies to AWS accounts whose first use of any Claude model there was on or after August 31, 2026. On Claude Models on Google Cloud (Google managed), the same date applies to Google Cloud projects. Accounts and projects that started earlier can see the error or no error.

**Do you submit work through the Message Batches API?** Don't rely on the per-model defaults. Items that omit the setting return no error, and the API can drop their failing thinking blocks.